**Q: We're pinned to Claude Sonnet 5.5 and staying in AWS. I tried to find it under Bedrock for per-message effort and came up empty. Am I missing something?**

Look at Claude Platform on AWS instead. Neither Amazon Bedrock nor Amazon Bedrock (`bedrock-runtime`) lists Claude Sonnet 5.5 for per-message effort, the beta that changes the effort level mid-conversation with a system message. The same is true of Claude Opus 5 and Claude Haiku 5.5, which also appear only on Claude Platform on AWS among the AWS options.

That platform's Messages API list has eight models: Claude Fable 5.2, Fable 5.1, Opus 5.6, Opus 5.5, Opus 5, Sonnet 5.6, Sonnet 5.5 and Haiku 5.5. Send the `mid-conversation-output-config-2026-07-01` header, and avoid `thinking: {"type": "between_tools"}` on Sonnet 5.5, which makes the effort change return a 400 error.